Elena's Zoom app began behaving oddly after she added a second module by copying the first one's settings. Incoming notifications no longer seem to reach the right place, and she can't spot an obvious error in her handlers.

One thing to check is the port. Her app uses Zoom Rivet, whose module clients include a webhook receiver, and the rivet-sdk skill in the partner-built Zoom plugin (anthropics/knowledge-work-plugins) notes that in Rivet's sample patterns each module runs its own receiver port. It warns that if multiple modules share one port by mistake, "webhook routing and verification behavior can break in non-obvious ways."

Elena should compare the `port` option on both clients and assign unique values if they match. She should then confirm that each Zoom Marketplace endpoint URL targets the right module's receiver port, with `/zoom/events` in the path.